**`ZoomCCContext` in the Zoom Contact Center iOS SDK**

`ZoomCCContext` is the object that an iOS app creates during context initialization of the Zoom Contact Center SDK. The iOS lifecycle reference in the contact-center skill of the partner-built Zoom plugin, in Anthropic's `knowledge-work-plugins` repository, gives three steps. The app first creates the `ZoomCCContext`. It then configures the user name, the cache folder and, optionally, share settings. Last, it sets the context on the instance returned by this call:

```swift
ZoomCCInterface.sharedInstance()
```